To save effort between semesters, a developer at a university library plans to destroy the course-reserves assistant's whole setup in June and bring it back in September. The configuration, written for the beta Anthropic Terraform provider, includes an `anthropic_workspace` and, in a second configuration, an `anthropic_skill` that has collected several versions.

Neither destroy works as a pause. Destroying the workspace archives it for good, and the API keys belonging to it end at the same time, so any library system still calling Claude with one of those keys loses access. Destroying the skill deletes every version it has, including the older ones.

If she wants the same workspace, keys or skill history in the autumn, those resources stay in place. What a destroy does to other resource types is described on the provider's deletion protection page and on the Terraform Registry.